**Sorting failed model runs by cause**

Every failure in Nomvula's invoice-processing service currently lands in one alert channel labelled "model broke". She wants rate limiting separated from everything else.

The Claude API records the cause on the OpenTelemetry `anthropic.model_request` span, which it emits for each run of a model in Messages API requests and Managed Agents sessions. If the model request failed, the string attribute `error.type` holds the error type, for example `rate_limit_error`. When the request failed without an error response, the value is `api_error`.

The advisor tool is handled differently: for it, `error.type` is the `error_code` of the tool's error result.

Nomvula can route `rate_limit_error` to one alert and `api_error` to another. She should keep a catch-all rule for other error types and for the advisor tool's `error_code` values.